**Why shell start-up files may run before approval in Claude Code**

To make a session's first Bash command faster, version 2.1.327 of Claude Code lets the shell's start-up files run ahead of the approval for that command. The consequence to note is that refusing the command does not mean the start-up files stayed unrun. Anyone who does not want this behavior can disable it with one variable set to 1:

```bash
CLAUDE_CODE_DISABLE_SHELL_HEAD_START=1
```